Executor and advisor are the two roles in the Claude Platform's advisor strategy. The executor is the smaller model, and it runs the agent loop. The advisor is a frontier model that the executor escalates to on demand, for plans and for corrections. Spending on the frontier model therefore tracks how often the executor gets stuck. The strategy fits serial work that is hard only in spots. A coding agent is the typical case, since it takes many turns between a few real decisions.